**`Content-Disposition` as the test for a ZIP response**

`Content-Disposition` is the response header that tells a client whether Download Code Artifact Version Content, the Compliance API endpoint for fetching one Artifact version, returned an archive. Setting `multi_file_format=zip` does not guarantee one, because a version can still come back as a single file. The client should check whether the file name in the header ends in `.zip`. An archive is named `{artifact_id}-{version_id}.zip`, while any other response is named `{artifact_id}-{version_id}.txt`, whatever its content is.